Security scanning and bill-of-materials work in the Snyk Security plugin for Claude are represented by six named tools. Four carry the name of a scan: `snyk_code_scan`, `snyk_sca_scan` (SCA is Software Composition Analysis), `snyk_iac_scan` (IaC is Infrastructure as Code) and `snyk_container_scan`. The remaining two use the abbreviations for Software and AI Bills of Materials, and they are `snyk_sbom_scan` and `snyk_aibom`.